**What stays the same in the environment when upgrading the Claude Python SDK to 1.x**

A project on Pydantic v1 does not have to migrate to Pydantic v2 in order to upgrade Anthropic's Python SDK from 0.x to 1.x, since the new major version works with either. Nor do the package extras need renaming. Whatever was written in brackets after `anthropic` in the dependency file, whether `[vertex]`, `[bedrock]` or `[aiohttp]`, is still valid for `anthropic` 1.x exactly as spelled before.